One key can produce two different errors in the same sandbox script: 404 when the script uploads or downloads a file, and 403 when it makes any other Files API request or calls the Messages API, Message Batches API, Models API or something similar. That pattern is what a key owned by an organization other than the session's receives from a `limited` cloud sandbox in Claude Managed Agents (beta). The rollout is staged and begins on December 14, 2026.